Claude Docs, Slides, and Sheets are among the artifacts that cannot become desktop apps. For an artifact that can be installed, such as a tool used every day, the path starts with updating Claude for Mac or Windows. The user then opens the artifact, goes to the Share menu, and selects the option named "Install as app."